The **Configure options** form for plugins in the Claude Code VS Code extension masks sensitive text fields. A secret that you saved earlier is displayed as **(unchanged)**, and leaving that field blank keeps the saved value. Once you save changes in this form, the open sessions reload their plugins, and the plugins dialog shows **Restart Claude to apply plugin changes**.